`disableArtifact: true` switches off Claude Code's Artifact tool, which publishes session output as a private page on claude.ai, for every session the settings file applies to. No other settings file turns the tool back on. The key is deprecated in favor of `enableArtifact` but is allowed in user, project, local and managed files. Left unset, it lets the tool follow your account's availability.

```json
{
  "disableArtifact": true
}
```